**Rejected and Accepted Supports: A Comparison Under Rule R4 of `k12-lesson-differentiation`**

Rule R4 in the English language arts (ELA) reference of Anthropic's `k12-lesson-differentiation` skill governs scaffolds, the supports given to below-level students. Its principle is that scaffolds support thinking without revealing answers. The permitted families are sentence supports, graphic organizers, annotation cues and vocabulary supports. Answer-revealing hints and simplified content substitutes are never permitted.

| Area | Listed as a failure | Listed as acceptable |
|---|---|---|
| The text or prompt | Substituting an easier text, passage or writing prompt | Chunked reading with guided annotation cues, such as circling the main idea, underlining one piece of evidence and marking an unknown word with "?" |
| Preparing to read | Telling students what the text is about before they read | Pre-teaching 3–5 key terms, defined in student-friendly language and available during reading and writing |
| Organizers | Pre-filled organizers that leave only a blank for the final answer | Graphic organizers matched to the literacy task |
| Sentence help | A starter that answers the task: "The author argues that slavery was wrong because…" | A support that structures the student's own thinking: "The author argues that ______ because ______" or "My claim is ______. One reason is ______." |
| Demand | Reducing the writing purpose, such as argument to summary or multi-paragraph to single sentence, when the standard requires the original form | Requiring fewer text-evidence examples, such as 1 instead of 3 |

The last row carries a condition. A smaller number of evidence examples is acceptable only when the task type is preserved, so the student still finds evidence in the text. Switching the student to a different task type falls outside what the skill allows.